**Review checklist: quiet surprises in Cowork projects**

Run through these checks when a Cowork project seems to behave oddly. All of them apply where an organization deploys Claude Desktop with its own model provider.

**Was the task moved in rather than started there?** A task moved into a project can use the files added to the project. It can't use the folders connected to the project. Moving it out again doesn't remove the access it gained.

**How was New opened?** A task started from **New** with a project selected can be limited to one folder plus the project's files. That happens if a link or another app has opened New at the project's folder since you started Claude, if a link gave words of your message, or if the folder is one that you have to add again.

**Do two projects share a first folder?** Then the task gets that folder alone, and Claude isn't told. To use another folder in either case, add it to the task or start the task from the project's page.

**Is the web page on screen the latest one?** This check also requires that the organization has turned on the project coordinator. A web page opened from the project's **Files** or from Claude's message refreshes by itself when Claude changes it. After you click in the page, it holds still and the file may be marked **Out of date**. The new version arrives once Claude is done or waits for your answer and you click or type in the message box. Typing in the page keeps the old version with your input. **Reload** is available at any time in both cases, but whatever you did in the page is lost.